The visualizations built with Claude in the International Rescue Committee's Burkina Faso pilot widened who could work with health data, according to Kristy Crabtree, the IRC's global lead of technology for programs. She told Anthropic that their quality made it easier for non-measurement staff, such as health professionals, to engage with the information than a pivot table did. Because teams could adjust and adapt the visualizations over time, she said, they had better discussions about the data than they had ever had before.